An elevator-maintenance firm widened its federation rule from one Claude workspace to three, so that a single pipeline identity could serve every region. The engineer now needs a run to target the northern region, and editing `workspace_id` in the provider block doesn't steer it.

With the Anthropic Terraform provider, a federation profile acts in its rule's workspace, unless the profile's only scope is `org:admin`. That was unambiguous while the rule covered one workspace. Once a rule covers several workspaces or all of them, the choice comes from the `workspace_id` setting inside the profile file.

The engineer therefore writes the northern workspace's ID into the profile file. The provider block's `workspace_id` can hold the same ID as a check, and the provider stops with an error if the two differ. A federation token with only `org:admin` is organization-level, and its block can't set `workspace_id`.